**We never set a house style. Who will the stakeholder-summary skill assume it's writing for?**

A procurement reader or a department head. The skill, part of the commercial-legal plugin in Anthropic's claude-for-legal repository, first reads the `## House style` section of this file to learn who reads stakeholder summaries and how long they should be:

```
~/.claude/plugins/config/claude-for-legal/commercial-legal/CLAUDE.md
```

When that section doesn't specify, the defaults are procurement or a department head as the audience, two paragraphs at most, and no legal terms of art. Different audiences need different summaries, so the skill also tells Claude to ask who the summary is for whenever context doesn't make it obvious.